**How to check the findings in a `/summarize` result**

The research-agent demo in Anthropic's repository anthropics/claude-agent-sdk-demos has a `/summarize` slash command that turns saved research notes into an executive summary. The first three parts of that summary present findings, and each has requirements that you can check the output against.

**Step 1: Read the Executive Overview.** The command sets its length at one paragraph. Look for three things in it: a statement of what was researched, the key findings at a glance, and a bottom-line takeaway. An overview that runs to three paragraphs, or that never reaches a takeaway, does not match the instruction.

**Step 2: Count and weigh the Key Insights.** This part is written as bullet points, and the command words its requirements this way:

```markdown
### 2. Key Insights (Bullet Points)
- Top 5-7 most important findings
- Ranked by significance
- Each insight should be actionable
```

Confirm that there are five, six or seven bullets, that their order reflects significance, and that each one is something a reader could act on.

**Step 3: Match Detailed Findings by Topic to the notes.** List the files in `files/research_notes/`, the folder where the demo's Researcher subagents save their work. The command asks Claude to cover each research note, so every note should be represented. For each one, expect the topic or subtopic it covered, its main findings and the key sources it used.